# How to add a document-reading MCP server to Claude Code

This procedure gives Claude Code the ability to read PDF and Word documents through a custom MCP (Model Context Protocol) server. An MCP server supplies extra functionality to Claude, and you register it by giving Claude Code a name and a start command.

**Step 1: Build the tool.** Write an MCP server that has a tool named `document_path_to_markdown`. The tool converts the contents of a document to markdown format.

**Step 2: Note the start command.** Registration needs the command that launches the server. In this example the server starts with `uv run main.py`.

**Step 3: Register the server.** Use the command line. The general form puts the server's name first and its start command after it:

```bash
claude mcp add [server-name] [command-to-start-server]
```

With the name `documents` and the start command from step 2, the line becomes:

```bash
claude mcp add documents uv run main.py
```

**Step 4: Start Claude Code.** A registered server needs no separate connection step, because Claude Code connects to it automatically at startup.

**Step 5: Ask for a conversion.** Type a request in plain language:

```
Convert the tests/fixtures/mcp_docs.docx file to markdown
```

The request names the file and the format but not the tool. Claude Code automatically uses `document_path_to_markdown` to read the Word file and returns the converted content.